**A plant-identification command in Rust, grown from the smallest Claude call**

Every call in Anthropic's beta Rust SDK is asynchronous; no blocking interface exists. The project therefore needs Tokio next to the SDK:

```bash
cargo add anthropic
cargo add tokio --features macros,rt-multi-thread
```

The smallest working program confirms that the setup is sound before any image is involved:

```rust
use anthropic::Client;
use anthropic::types::messages::{MessageCreateParams, MessageParam};

#[tokio::main]
async fn main() -> anthropic::Result<()> {
    let client = Client::from_env()?;
    let params = MessageCreateParams::new(
        "claude-opus-5-6",
        [MessageParam::user("What is the capital of France?")],
        16000,
    );
    let message = client.messages().create(&params).await?;
    println!("{}", message.text());
    Ok(())
}
```

`MessageCreateParams::new` receives the model, the messages and, last, `max_tokens`. The return type `anthropic::Result<()>` lets `?` pass errors up, which is why `main` closes with `Ok(())`. The reply's text comes from `message.text()`.

For the real tool, the user turn becomes an array of two blocks. Here `photo` holds the raw bytes of a PNG file:

```rust
let turn = MessageParam::user([
    ImageBlockParam::from_bytes(photo, Base64ImageSourceMediaType::Png).into(),
    ContentBlockParam::text("Which plant is this?"),
]);
let params = MessageCreateParams::new("claude-opus-5-6", [turn], 16000);
```

The `.into()` converts the image block so that it can share the array with the text block. Do not encode the photo first, because the SDK applies base64 itself.

To learn how many tokens this request contains, derive the counting parameters from the request that you already built:

```rust
let count = client
    .messages()
    .count_tokens(MessageCountTokensParams::from(&params))
    .await?;
```

Only a reference to `params` is taken, so the same value can go to `create` afterwards.